Yuki keeps the books for a translation agency on a Claude Team plan. Project leads who have Claude batch-process documents run through their share of usage faster than colleagues who ask short questions, and she wants a ceiling on any extra charges.

That pattern is expected in the unified Claude experience, which combines chat and Cowork. Tasks that run code or work with files can use more of a member's seat allowance than a quick chat does.

If the organization has turned on usage credits, work beyond the seat allowance is billed at standard rates, up to any organization-wide spend limit. Yuki can ask an owner to set that limit in Organization settings > Usage. Per-member limits are also available, but only for some organizations, so the agency may or may not have that option for individual project leads.